**What history does an edit request need?**

*New to multi-turn calls. Claude made a deck through an Agent Skill, and now I want to say "Add a fourth slide". Do I send only that sentence?*

Send the conversation so far along with it. In the Anthropic Go SDK, `Messages` lists the original user message, then the earlier reply converted with `response.ToParam()`, then the new instruction. `Tools` declares the same code execution tool as the first call.

```go
Tools: []anthropic.ToolUnionParam{
    {OfCodeExecutionTool20260521: &anthropic.CodeExecutionTool20260521Param{}},
},
Messages: []anthropic.MessageParam{
    anthropic.NewUserMessage(anthropic.NewTextBlock("Create a 3-slide presentation on X")),
    response.ToParam(),
    anthropic.NewUserMessage(anthropic.NewTextBlock("Add a fourth slide")),
},
```

`ToParam()` turns a `Message` response into a `MessageParam` for history. To stay in the same container, `Container` should use `OfContainers` with the same `Skills` plus `response.Container.ID` when it isn't empty.